**Logging `thinking_mismatch_allowed`**

`thinking_mismatch_allowed` is the entry to log for a record-only pass of the Claude API's preserved-thinking check. Production requests send the check's header with the `drop_block`/`error` field unset, and the entries reveal edits to earlier history without changing what the model receives. Two limits apply. The entries are a lower bound on what `drop_block` would remove. The pass also does not work where the check is enforced by default, since those requests still get a 400: the 5.6 models, Claude Fable 5.2, Claude Mythos 5.2 and, on the Claude API, Vertex and Foundry, Claude Mythos 5.1.